**Q: Before I write any code, what do I need in place for the Zoom Video SDK UI Toolkit?**

The `ui-toolkit/web` skill, from the partner-built Zoom plugin in the anthropics/knowledge-work-plugins repository, names four prerequisites for this prebuilt video UI library:

1. Zoom Video SDK credentials, which come from the Zoom Marketplace (https://marketplace.zoom.us/).
2. A React version compatible with your installed UI Toolkit package. Check the package's peer dependencies; React 18 is common.
3. Server-side generation of the JWT, the signed token used to join a session. The SDK secret must never be exposed.
4. A modern browser with WebRTC support.

On the second item, the skill ties the requirement to whichever toolkit version you have installed, so the peer dependencies settle which React release you need.